**Our users want more room for task files in Claude Desktop on 3P. I remember a key called `coworkVmDiskSizeGB`. Is that still the one?**

That is the key's earlier name, and it's still the right one in two cases: on a Claude apps gateway, and on versions before Claude Desktop 19.28495.0. Otherwise, use `workspaceVmDiskSizeGB`. The setting is available in Claude Desktop 19.9903.0 and later, and it sizes each user's disk for the working files of tasks anywhere from 10 GB, the default, up to 100 GB. Any increase comes on top of the recommended free disk space for Claude Desktop on third-party (3P). Raising it to 30 GB on a Windows device, for example, adds 20 GB to the recommended 20 GB, so keep 40 GB or more free.